Someone naming a call to action, wording a confirmation dialog, filling an empty state or writing onboarding text is doing work that Anthropic's Design plugin has a trigger for. So is someone who asks "what should this button say?", says "review this error message", or uses the words "write copy for". Each of these cues is meant to bring in the plugin's ux-copy skill, which writes or reviews the words in an interface.